A translation bureau's monitoring watches certificate expiry on exactly one server, the original machine linking Claude to its glossary tools. The second machine, added in spring, isn't on the dashboard, and the developer assumed renewals reach it automatically.

They don't. On a Claude Enterprise MCP tunnel served from several Docker Compose hosts, when setup issues the server certificate, only the first host (the one set up first) renews it, about every 60 days. An added host holds a copy, and each new certificate has to be copied to it from the first host. When a copy expires, requests fail. The developer should alert on the certificate expiry date of every host, not only the first, and after each renewal or new certificate authority (CA) update the added hosts one at a time.